Which tools does the Field monitor agent in Claude Managed Agents get? Its `agent.md` grants an agent toolset and a toolset tied to the Notion MCP server. The tie is made by name: the string `notion` appears as the server's `name` and again as `mcp_server_name`. The two grants are the `agent_toolset_20260401` and `mcp_toolset` items of the `tools` list.

```yaml
mcp_servers:
  - name: notion
    type: url
    url: https://mcp.notion.com/mcp
tools:
  - type: agent_toolset_20260401
  - type: mcp_toolset
    mcp_server_name: notion
```